Because of intersegment eliminations, adding up a company's segment revenues often gives a figure larger than its consolidated revenue. Segment "% of Total" values in a tear sheet are therefore calculated against consolidated total revenue from the income statement, which keeps the percentages aligned with the total revenue figure shown elsewhere in the document. Claude follows this as Rule 8 of the Data Integrity Rules in the tear-sheet skill, found in the S&P Global plugin in anthropics/financial-services on GitHub.